Updating a Claude Code plugin won't fetch its packages when the dependency install is unable to run at all. If the obstacle is the lockfile, such as a Yarn, pnpm, or `bun.lockb` one, the plugin's author needs to replace it. If the lockfile's package manager is absent from your computer, you can install that package manager and update the plugin afterward. To learn which obstacle applies, read the reason in the note that `/plugin` and `claude plugin list` display: `were not installed, because ...`.